**Can our security team see Cowork sessions in the SIEM as they happen?**

Yes, through an OTEL endpoint. You set up the endpoint to export Claude Cowork session data to your SIEM or observability platform, and it delivers real-time, event-level telemetry for Cowork sessions. That differs from the admin dashboard in claude.ai, whose data refreshes daily, and from the Enterprise-only Analytics API, which aggregates usage per day. One caution applies: if your organization runs parent-child, test the OTEL export in a sandbox first. Wiring this up belongs in the deployment stage, and your OTEL dashboards should be live and receiving data before a pilot group gets access to Claude Cowork.